Suppose your app is mid-review and you want to add `https://app.example.com/callback`, but an older entry points to a domain that you don't control. Only two things have to be on a proven domain for the edit: the homepage and the address being added. The older entry is left alone. Sign in with Claude (beta) exempts already registered redirect URIs from domain proof during a review, and it exempts newly added local URIs such as those on `localhost` too.